Searching the Python SDK for separate "add one" and "delete one" calls, a developer at a solar installation company comes up empty. She wants her internal tool to give Claude one more add-on in the site-survey Slack channel.

The Bundle plugins endpoints of the Claude Tag API (beta, Claude Enterprise organizations only) offer two operations: getting a Bundle's plugins and updating them. A Claude Tag Bundle gives Claude tools in the Slack channels and workspaces it's attached to. She combines both calls:

```python
client = anthropic.Anthropic()
bundle_id = "capp_011CZkZjLP1cWxj5EtMmdgbq"

current = client.beta.organization.claude_tag.bundles.plugins.retrieve(bundle_id)

client.beta.organization.claude_tag.bundles.plugins.update(
    bundle_id,
    plugin_ids=[*current.plugin_ids, "plugin_01Mr2wP7sU3aJ8vX5cY6nS9t"],
)
```

The Enterprise Admin API key needs `read:claude_tag` for `retrieve` and `write:claude_tag` for `update`. To remove a plugin, she sends the list without its ID. Because `update` replaces the whole list, the read must be fresh, or a plugin added in claude.ai since then is removed. An update can also end a running session and start a new one.